# When a Claude Prompt Cache Entry Can Be Read

Prompt caching on the Claude API stores a processed prompt prefix up to a `cache_control` marker, called a breakpoint. A later request with the same prefix reads the entry only if two further conditions hold: one about distance and one about timing.

**Distance.** A breakpoint searches backward for an earlier entry, and the search covers at most 20 positions. This limit is the 20-block lookback window. When the earlier entry sits further back, the request misses the cache, and nothing signals the miss.

Positions are not always single blocks. On the Claude API, consecutive `tool_use` blocks count together as one position, and consecutive `tool_result` blocks likewise count as one. A turn in which the model calls many tools in parallel therefore takes up little of the window, and the previous request's entry remains reachable.

Other content is counted less kindly. A long loop of sequential tool calls, or a turn with many text or image blocks, can add more than 20 positions. The next request's breakpoint then fails to find the old entry. Two remedies exist: add an intermediate breakpoint about every 15 positions in a long turn, or place the marker on a block no more than 20 positions from the last cached block of the previous turn.

**Timing.** An entry becomes readable only once the response that creates it begins streaming. Suppose N requests with identical prefixes are sent at the same moment. Each is still writing while the others look for something to read, so all N pay full price.